**Prerequisites for uploading plugin builds from CI**

Uploading every tagged build from CI, with the pipeline deciding when a build is served, works only under certain conditions in the Plugins API for Claude Enterprise organizations. The organization must own the plugin. The Enterprise Admin API key must hold `write:plugins` as well as `read:plugins`. Finally, the plugin's marketplace must accept uploads, which rules out any marketplace that synchronizes from Git and calls for a `manual` one.